Knowing where a negotiating option ends up means accounting for the answer the other side will give to it. A Claude marketplace plugin claims to do this: according to its listing, it takes each real option and plays it forward to its end state with the other party's response included. Lex from SigmaStudioz makes the plugin, which is named What If the Tactician Built This.